**Does where our organization stores data affect adding repos to a Claude Tag Bundle?**

*Our Claude Enterprise organization stores its data outside the US. I figured that had nothing to do with GitHub setup, and that an admin key with `write:claude_tag` was enough to add repositories.*

It does affect it. Organizations that store data outside the US are among Claude Tag's organizations with restricted changes, and those organizations can't add repositories to a Bundle, the object that gives Claude GitHub access wherever it is attached in Slack.

The `write:claude_tag` scope on an Enterprise Admin API key is what the beta Claude Tag API requires for changing a Bundle's lists, but this restriction applies to your organization, so holding the scope doesn't settle it. Storing data outside the US is one case within the restricted group.